Two rules limit what Claude may do when managing workspaces for a practitioner with several clients. Reading from one matter while working in another is ruled out unless the practice-level CLAUDE.md has `Cross-matter context` set to `on`. Writing files waits until the user has been shown the change and has confirmed it. Both instructions come from the matter-workspace skill in privacy-legal, the Privacy Counsel Plugin in Anthropic's claude-for-legal GitHub repository.